**Q: Is Claude in Outlook just for email? What eats my day is finding a slot that works for five people and then walking into meetings unprepared.**

Claude for Outlook covers the calendar as well as the inbox. For scheduling, it finds meeting times across attendees and drafts the invite into Outlook's native appointment form. For preparation, it can produce a one-page brief for your next meeting, drawn from recent threads and attached documents.

Features that look beyond the open email, including free/busy lookups and search, need a one-time approval to read your mailbox. In some organizations only an administrator can give that approval, so you may have to ask your Microsoft 365 administrator first.